**Getting a Go message's role as a string in Claude API SDK v2**

Sometimes Go code only needs the role as text, for example to print it in a log line. With v2 of the Claude API Go SDK (API version `2026-10-21`), the role types `MessageParamRole` and `BetaMessageParamRole` and their constants no longer exist. To reach content, test the union field first, as in `if message.OfUser != nil { blocks = message.OfUser.Content }`. To get the role itself, call `message.GetRole()`. It returns a pointer to a `string`, so check it before dereferencing: a message with no field set yields `nil`.